Mei, a QA engineer, has started passing tasks to helpers in Claude Code by trial and error. She can't explain what happens behind the handoff, and she is unsure which jobs are worth delegating at all. She wants structured teaching.

Claude Academy's "Introduction to subagents" (4 lessons, 45 minutes, no completion badge) covers this ground. Subagents are isolated Claude Code assistants that work in their own context windows. By the end, Mei should be able to:

- Explain how subagents work: the separate context window, how inputs flow in, and how summaries come back.
- Create custom subagents by asking Claude to write them, for workflows like code review and documentation generation.
- Design reliable subagents with structured output formats, obstacle reporting, and limited tool access.
- Decide when subagents help most and recognize the common anti-patterns to avoid.